**I've got some raw clips of myself speaking and I'm new to AI Producer by OpusClip. My understanding is that I give the editing instructions in chat, but the export happens in a separate preview. Have I got that right?**

That matches how the plugin's listing in the Claude marketplace describes it. You upload your footage first. In the chat you then direct four kinds of edit: cuts, captions, reframing and motion graphics. After that you open the AI Producer preview, where you can either refine the talking-head video further or export it.